A Business Associate Agreement (BAA) with Anthropic narrows where Enterprise Frontier Safeguards (EFS) can be used. For a company that has one, EFS is not currently available on two platforms: Amazon Bedrock and Claude Models on Google Cloud (Google managed). Both are otherwise among the platforms where offering EFS to Claude customers is in beta, so the restriction comes from the BAA.